**Single-player and multiplayer AI in the Claude Academy course "Building Effective Human Agent Teams (Beta)"**

"Building Effective Human Agent Teams (Beta)" on Claude Academy is built around two terms: single-player AI and multiplayer AI. Single-player mode is the familiar one, and the course describes it as the way most people use AI. A person asks the AI for help completing a task, and the AI serves as a trusty assistant.

Multiplayer AI is where many teams are heading, and the course ties that movement to the growing capability of agents. It uses two images to describe the shift. One is "donning an AI super suit." The other is building a human-agent team, and the course says the move to multiplayer AI resembles this second picture far more than the first. It adds that building such teams takes intention and skill.

The course has two purposes that match this framing. It explores the benefits of moving from single-player to multiplayer AI, and it teaches how to get a team ready for the shift.

One of its stated learning outcomes is explanatory. A learner who finishes the course should be able to explain how work changes when their team leaves single-player AI for multiplayer AI. A manager asked by colleagues what will be different once the team moves to multiplayer AI is in the kind of conversation that this outcome addresses.